Each time a user replies in Arjun's travel-planning chat, his backend resends the whole history to Claude, and he would like the earlier exchanges to be reused. Incremental prompt caching in the Claude API handles this. A cache breakpoint is a block marked with `"cache_control": {"type": "ephemeral"}`.

The Claude Cookbook tutorial of August 14, 2024, written with the Anthropic Python SDK and `claude-sonnet-4-5`, marks the text block of only the most recent user turn on each request and sends every other turn unchanged. The breakpoint therefore moves forward as the conversation progresses. Arjun's second request looks like this:

```python
messages = [
    {"role": "user", "content": [{"type": "text", "text": "Plan three days in Lisbon."}]},
    {"role": "assistant", "content": [{"type": "text", "text": first_reply}]},
    {"role": "user", "content": [{
        "type": "text",
        "text": "Add a rainy-day option.",
        "cache_control": {"type": "ephemeral"},
    }]},
]
```

On the third request, the marker sits on the new user turn instead.